A product analyst has published sixteen artifacts for different teams and wants one Claude Code session on her laptop to keep watch over all of them. On an earlier version she remembers hitting a ceiling at ten and having to choose which ones mattered most.

Claude Code 2.1.299 improved artifact watching: a local session can now watch up to 25 published artifacts at once, up from 10. Her sixteen fit within a single local session once she is on that release, with room for nine more.

A limit still exists. If her collection grows to thirty, one local session cannot watch them all at the same time, because 25 is the new maximum. The figure is stated for local sessions and for published artifacts.